A web developer gives Claude a long task in VS Code, switches to her browser and returns twenty minutes later to find it had been waiting for her answer. She would like an alert when that happens.

Claude Code 2.1.354 added optional system notifications to the new look in VS Code, for when Claude needs the user while they're in another window. They are optional, so she has to turn on the `claudeCode.systemNotifications` setting.

The same version added another message she may meet in VS Code: a dismissible warning when an environment variable turns prompt caching off. It appears for `DISABLE_PROMPT_CACHING` or for a per-model variable such as `DISABLE_PROMPT_CACHING_OPUS`. If she set one on purpose, she can dismiss the warning.